**MCP prompts in Claude Code**

MCP prompts are prompts that an MCP server exposes, and in Claude Code they appear as commands. Commands are what you type at the start of a message, beginning with `/`, to control Claude Code from inside a session. An MCP server is therefore one place a command can come from, in addition to built-in commands and skills. The `/mcp` command is how you set up the servers a project needs.